Custom slash commands were introduced in Claude Code 0.2.31. Markdown files placed in .claude/commands/ directories appeared as slash commands, and those commands inserted prompts into the conversation. Claude Code is Anthropic's agentic coding tool that lives in the terminal. The same version also added an MCP debug mode, run with the --mcp-debug flag.